`/phone/numbers` is where the Zoom Phone API lists phone numbers, through the GET operation `listAccountPhoneNumbers`. One number is addressed at `/phone/numbers/{phoneNumberId}`, where GET reads it (`getPhoneNumberDetails`) and PATCH updates it (`updatePhoneNumberDetails`). BYOC phone numbers have their own path and are added with `POST /phone/byoc_numbers` (`addBYOCNumber`). The Zoom plugin's Phone reference in Anthropic's knowledge-work-plugins repository places these operations under the Phone Numbers tag.